`tres-request-skill-update` is the feedback skill of the TRES Finance plugin, used directly in Claude Code. It takes feedback about any part of the plugin: bug reports, feature requests, skill improvements, new skill ideas, MCP issues or positive feedback. The skill guides the user through articulating clear, actionable feedback and saves the result via the TRES MCP so that the team can review it.